A product manager at a ticketing company wants her own team to supply the short code that links a visitor with a support representative. She asks the developer whether Zoom's shared browsing allows that and where it gets switched on.

The Zoom Cobrowse SDK has an option called Bring Your Own PIN. According to the get-started guide in the Zoom plugin for Claude, it is controlled by `enable_byop`, an optional field in the payload of the JSON Web Token (JWT) used for authentication.

Setting `enable_byop` to `1` turns Bring Your Own PIN on. Setting it to `0`, or leaving the field out altogether, keeps it off. Because omission means no, a token holding only the six required fields (`app_key`, `role_type`, `iat`, `exp`, `user_id` and `user_name`) doesn't enable it. The developer adds the field to the payload before the token is signed on the server.